**`~/.claude/skills/` and `~/.claude/commands/` in Claude Code**

`~/.claude/skills/` holds the skills you built for yourself, and `~/.claude/commands/` holds your personal commands. Claude Code makes both available in all your projects on the machine. Their formats are the same as the project directories `.claude/skills/` and `.claude/commands/`: a skill is a folder with a `SKILL.md` file, and a command is a single-file prompt. You invoke a skill with `/skill-name` and a command with `/command-name`, and Claude can also invoke either when it matches the task to one.